# Troubleshooting: Create Plugin refuses or stalls an upload

These entries cover `POST /v1/organizations/plugins` in the Claude Plugins API, which is available only to Claude Enterprise organizations without HIPAA readiness enabled. The endpoint uploads a new organization-owned Plugin into a plugin marketplace.

## The name is rejected

The Plugin's `name` is read from the uploaded manifest, `.claude-plugin/plugin.json`, so the correction goes there. A valid name has at most 64 characters and uses lowercase letters from any alphabet, digits, and hyphens. `Review_PR` fails because of its uppercase letters and underscore, while `review-pr` passes. Spaces and other punctuation are rejected too.

## 409 with `plugin_name_taken`

Names are unique within a marketplace, and this one is already in use. When a Plugin holds the name, `details.plugin_id` gives that Plugin's ID, so you can see what you collided with.

## 409 with `skill_name_taken`

This refusal applies to Plugins going into the organization's library marketplace. One of the Plugin's skills has the same name as an organization skill that the Plugins API does not list. Read the name from `details.skill_name`, then either rename the skill in your Plugin or remove the organization skill in claude.ai.

## 503 with `registration_pending`

Despite the status code, the upload was saved. The Plugin and its version are stored, and `details` holds their IDs, but they are not yet usable in claude.ai. Do not send the create request again, because the stored Plugin now holds the name and the retry would return `plugin_name_taken`. Create a version on the stored Plugin instead, which completes it.